**Previewing a swap reprice in the TRES Finance plugin**

The TRES Finance plugin for Claude Code includes `tres-asc845-swap-reprice-skill`, which applies equal-value exchange under ASC 845 (Nonmonetary Transactions) to swap transactions. It reprices the inflow legs of a swap (the assets received) to match the outflow legs (the assets surrendered), so that the clearing account nets to zero. The skill separates planning that change from making it.

Two scripts do the planning. `scripts/orchestrate_reprice.py` is the primary entry point: it parses the JSON returned through MCP, filters it, produces a preview, and writes out both the plan and the mutations. The arithmetic lives in `scripts/reprice_swaps.py`, the core ASC 845 repricing engine. The orchestrator imports that engine, and it can also be run standalone.

Claude then shows the user the orchestrator's stdout summary, the plan JSON, or both. Each transaction gets a row with five columns: TX Identifier, Outflow Total, Inflow Before, Inflow After and Adjustment. Aggregate stats accompany the table. They cover the total number of transactions affected, total outflow fiat, total inflow fiat before repricing, total inflow fiat after it, and the net clearing account residual before and after, which should go to $0. One more figure counts the subtransactions that were already priced manually and are about to be overwritten.

Nothing in TRES Finance has changed at this point. The skill's rule is "Never run mutations without explicit user confirmation." Only once the user confirms does Claude execute the `setManualFiatValue` mutation for each inflow subtransaction, taking its variables from `reprice_mutations.json`.